**Questions about flagged-session email in self-hosted Managed Agents**

Risk detection on a self-hosted Claude Managed Agents server checks agent sessions and can email about those it flags. These answers cover cases where a message is missing or incomplete.

*A session is flagged in the console. Why did no email come?*

Email about flagged sessions goes out only when a daily check finds new high-risk sessions. A check that fails sends nothing, and neither does one that reaches the spend limit.

*The page says "Risk detection limit reached." What happens next?*

The daily spend limit was hit, and the page may also show **Couldn't check any sessions**. The limit resets at 12:00 AM UTC, after which you can click **Run check** or wait for the daily check. Selecting fewer agents, which an administrator can do, helps keep checks below the limit.

*We restarted the server during the daily check. When does the email arrive?*

If the restart failed that check, the email waits for the next daily check.

*We just added `mail` settings. Will earlier findings be sent?*

No. Sessions that a daily check found while the server had no `mail` settings are never emailed.

*Can a dismissed session produce an email?*

It can, but only if a later review flags the session again.

*An email really was due. Where do we look?*

Send a test email, then search the server log for `risk detection email` and `refused some addresses`.

*Why don't the emails link to the console?*

The link needs `console.url`. Set it and apply the change.